**On-call card: wait, or act, when a workflow run slows or stops**

Use this card for Claude Managed Agents sessions with dynamic workflows, a beta feature (header `managed-agents-2026-04-01`). A workflow run is the background execution of a program the agent wrote, and its agents work in session threads that each have their own event stream.

**Do nothing yet** when a thread's stream shows a `session.error` typed `model_rate_limited_error` or `model_overloaded_error` and `retry_status.type` is `retrying`. The server is repeating the request, and the thread hasn't stopped.

**Wait a minute, then ask the agent to continue** when a thread has stopped with a `session.error` whose message names a rate limit. That points to the per-minute cap on the combined work of all your organization's sessions. With async tools the behavior differs: the server retries a tool call that meets the cap.

**Change the budget** when the session is `idle` with `budget_reached`. It shows `requires_action` instead if a tool call is waiting as well, and that call needs an answer. Raising or removing the budget resumes the runs it paused, except those that an interrupt also paused. If the session has used a model with no list price, raising does nothing and you must remove the budget.

**Investigate** when `retry_status.type` is `exhausted`, which means the thread failed. The workflow may let that failure end the run with `program_error`, and that error won't state the cause. Open the failed threads' events. Also look for an earlier `workflow_run.error`, because `program_error` can follow when the server finds, after the start, that the workflow breaks a rule other than a limit.